**Q: I'm scripting messages to a Claude Code cloud session from the terminal and want to recognize failures in the output. What do the errors look like?**

When you run `claude` with `--cloud <session-id>`, the Claude Code CLI puts `Error: ` in front of its error messages. This holds whether or not you include `-p`. When a message fails to be delivered, the reason is wrapped in this form:

```text
failed to send message to cloud session <id>: <reason>
```

The command that sends a message to an existing cloud session is:

```bash
claude -p "your message" --cloud <session-id>
```

Have your script look for the `Error: ` prefix to catch failures, and for the wrapper text to identify a failed delivery.